**Q: I'm a first-year analyst and my spreadsheet has market sizes like 18.5 and 2.3 billion dollars. How would Anthropic's pitch-deck skill round those on a slide?**

The pitch-deck skill in Anthropic's financial-services repository treats them differently by size. Large markets of $10bn or more typically round to the nearest $1bn, so 18.5 becomes $19bn. Markets under $10bn round to the nearest $0.5bn or $0.1bn, and the skill's example turns 2.3 into $2.5bn. For a size range, it matches the precision of the sources, with 14.9-22.1 shown as $15-22bn. The skill calls these typical conventions, to be adjusted for the magnitude of the values and the style of the template.